**`SDKStatusMessage` in the TypeScript Agent SDK**

`SDKStatusMessage` is a status update message in the TypeScript Agent SDK, for example one that reports compacting. It has `type: "system"` and `subtype: "status"`, and its `status` field is either `"compacting"` or `null`. Three fields are optional: `permissionMode`, `compact_result` (`"success"` or `"failed"`), and a `compact_error` string.

```typescript
type SDKStatusMessage = {
  type: "system";
  subtype: "status";
  status: "compacting" | null;
  permissionMode?: PermissionMode;
  compact_result?: "success" | "failed";
  compact_error?: string;
  uuid: UUID;
  session_id: string;
};
```